**No operator service account chosen: how the error reads**

Workspace mistakes in a linked billing app (Claude Platform OAuth, beta) are easy to spot, because the `unauthorized_client` refusal from the code exchange names the workspace problem, whether the default workspace is absent, archived, or lacks the operator service account as a member. Causes outside the setup checks, other than a service account that no longer exists, belong with Anthropic support or your account team. Forgetting to choose an operator service account is less obvious from the wording: `error_description` then says `the client is not registered for this grant`.